# Worked example: a Final MCP SEP that no longer matches the specification

Priya maintains a Model Context Protocol (MCP) server. While debugging, she reads the Specification Enhancement Proposal (SEP) that introduced a feature she uses and notices that its text differs from the current MCP specification. The SEP's status is Final.

**Which text does she implement?** The specification. A Final SEP preserves the design as it stood at acceptance and is frozen. Where the two have diverged since, the specification governs.

**Where does she report a flaw?** Her first thought is a pull request correcting the SEP. That is the wrong target. She files an issue against the specification instead. Had the SEP still been short of Final, the place to raise the problem would have been the SEP's own pull request.

**How does she trace the original proposal?** She opens the SEP's file in the `seps/` directory of the modelcontextprotocol/modelcontextprotocol repository and reads its git history, which is the record of the proposal.

**What if the design has to be replaced?** Suppose the working group for that area agrees to sponsor a new SEP that replaces the old one. Priya's draft carries a `Supersedes:` line in its header, and the earlier SEP's status is set to `superseded` by the sponsor, the maintainer responsible for status changes.

Her new design breaks existing clients, so the draft must include a Backward Compatibility section that gives the severity of the incompatibility and the migration path. She finds no security impact, and she still writes a Security Implications section that says so explicitly.